Payments taken online and in person, subscriptions, funding, reconciliation and fraud prevention are the areas that one plugin listing in the Claude marketplace groups under a single company. The stated reason for the grouping is "so growth never means more providers." The company is Mollie, and that wording comes from the Mollie plugin page on claude.com.